**Q: As a history department head, I care about citations. What happens when an excerpt in a Claude-made lesson isn't a word-for-word quote?**

Anthropic's `k12-lesson-plan-creation` skill has a rule for that. When a social studies excerpt paraphrases or composites period language instead of quoting a specific document verbatim, the skill tells Claude to set the card's `origin` field to:

```
"adapted from <publication>, <year>"
```

The stated purpose is to keep the card honest about provenance. In that case the citation names the collection and gives no page number. A page-precise citation such as "p. 254" belongs only on text quoted verbatim from that page, and every quotation is attributed to the document it actually comes from.